**`error.details.error_code` on Get RBAC Role**

`error.details.error_code` is the field of the response body in which the Claude API's Get RBAC Role endpoint (`GET /v1/organizations/rbac_roles/{rbac_role_id}`) reports its specific error codes. Those codes are `organization_type_not_supported` and `parent_organization_required`, both with HTTP status 400, and `rbac_role_not_found` with HTTP status 404. The endpoint, which retrieves a role-based access control (RBAC) Role for Claude Enterprise organizations only, can also return the general HTTP errors that any Claude API method can return.